**Per-tool access checks and step-up authorization in a C# MCP server**

Step-up authorization, where a Model Context Protocol (MCP) client asks for a scope it lacks, starts from a `403` challenge. A denied per-tool check in the MCP C# SDK doesn't produce one; the client sees a JSON-RPC error instead and can't start step-up from it. This applies to tools protected individually with the `[Authorize]` attribute, which the C# SDK supports for restricting single tools.